**Q: If a Claude Enterprise MCP tunnel image passes `cosign verify`, doesn't that prove I have the right release? Why does it matter where the digest came from?**

Older signed releases also pass the signature check, so a passing result can't tell you which release you hold. For that reason, take the chart version and the three digests from the MCP tunnel releases page, not from the registry. The digests cover the Helm chart, `tunnel-gateway`, and `tunnel-client`, and each starts with `sha256:`. Use those values in place of the placeholders in every setup command.

The releases page has a second job. If the signing identity changes, it gives the new value for cosign's `--certificate-identity-regexp` flag.